A brief "what I did and how" write-up can turn a single person's setup into a template or skill for a whole team, Anthropic's article on human-agent teams advises. The case behind it began when a product manager, helped by the developer experience lead, documented his setup in a canvas that colleagues copied; workshops and team-built git repos followed. Jaime DeLanghe called this effort highly self-organized, and it was Slack's push to get its product managers using Claude.